**Able to see past runs, blocked from starting a new one**

A person with the Viewer role on Claude Models on Google Cloud (Anthropic managed) can list deployment runs through `GET /v1/deployment_runs` and open one through `GET /v1/deployment_runs/{deployment_run_id}`, since Viewer holds `deployments.get`. Trying to trigger the deployment with `POST /v1/deployments/{deployment_id}/run` yields an HTTP 403 error for that same person. Triggering calls for the predefined User or Admin role, because those two carry the required IAM permission, `deployments.run`.